After removing duplicates, the `tres-export-3rd-party-contacts` skill in the TRES Finance plugin for Claude Code sorts the unidentified addresses by total fiat volume, which it defines as inflow plus outflow, in descending order. The most active counterparties therefore appear first in the exported workbook. The skill's reasoning is that these are typically the addresses a user will want to label first.